Greta, a platform engineer at a furniture manufacturer, copied her identity provider's address from an old wiki page when her team registered it with the Claude API. Now she has decoded one of the provider's tokens, and the address inside looks almost, but not quite, like what she remembers typing.

"Almost" is not enough. A federation issuer is the Claude API's record of an external OIDC identity provider that the organization trusts for the RFC 7523 jwt-bearer grant, and its `issuer_url` must match the JWT's `iss` claim exactly.

Greta can read the registered value with the Get Federation Issuer endpoint, `GET /v1/organizations/federation_issuers/{federation_issuer_id}`, then compare the returned `issuer_url` with the token's `iss` value character by character. The request takes the issuer's `fdis_...` ID and an OAuth access token with the `org:admin` scope; an Admin API key is not accepted.